**The adoption numbers aren't in organization settings**

Dana, an engineering manager, wants to know how much her developers use Claude Code. The Owner says she now has access, yet she searches organization settings and finds no usage reports.

She is looking in the wrong place. On a Claude Enterprise plan, the Analytics page is reached through Analytics in the user menu, not through organization settings.

The access comes from the Analytics admin permission in a custom role. This area has only a View level, with no Manage option. View covers usage analytics, Claude Code analytics, feature adoption metrics, and surveys, which she can both create and view. If the page still doesn't open, the Owner should confirm that Dana's role is set to "Custom" and that she belongs to a group assigned to the role, since admin permissions apply only to "Custom" members.